**Questions about injected commands in Claude Code skills**

An injected command is a shell command written in a skill as `` !`<command>` ``. Claude Code runs it as the skill loads and substitutes the output.

*My `PreToolUse` hook records shell calls. Why are the skill's commands missing from the log?*

That hook doesn't fire for injected commands executed at load time. Add a `PreSkillShellCommand` hook, which can log or block the injected commands that clear the permission check.

*In auto mode, Claude ran the command itself after the skill loaded. Is that expected?*

Yes. When an injected command would otherwise need your approval, auto mode lets the skill load and attaches an instruction for Claude to run the command first. Auto mode's normal checks then apply to Claude's call. Expect an abort instead if the skill is forked with `context: fork` and names an `agent`, or if the session gives Claude no access to the shell tool used for injected commands.

*The skill's `allowed-tools` covers my `git` command, yet the pre-approval is ignored in one directory. Why?*

Look at the closest repository at or above the working directory. If that folder has a `HEAD` file right next to `refs` or `commondir`, it looks bare. There, `allowed-tools` isn't honored for Bash commands that contain `git` or that Claude Code can't parse. Allow the command with `/permissions` in the session, provided you trust the folder.

*What does `No shell command in <name> was run` mean?*

A character the tool rejects appears in one of that skill's shell commands. Find it and delete it.